**Letting Claude Code rerun a lost MCP tool call**

When the connection to an HTTP MCP server or claude.ai connector drops before the answer arrives, Claude Code can't tell whether the tool ran, and it reports that the tool may have run. For some tools, a second call does no harm. If you build the server and a tool is of that kind, you can allow Claude Code to repeat the lost call: mark the tool as safe to repeat. Do this only where calling twice is safe.